# Review Comments on a Draft MCP Architecture Description

A teammate wrote four sentences describing how Visual Studio Code works with Model Context Protocol (MCP) servers. Each needs a correction.

**Draft:** "Visual Studio Code is the MCP client."
**Comment:** Visual Studio Code is the MCP host. A host is the AI application that coordinates and manages one or multiple MCP clients, and Claude Code and Claude Desktop are hosts too. An MCP client is a component that keeps a connection to an MCP server and obtains context from it for the host to use.

**Draft:** "One client object handles both the Sentry server and the filesystem server."
**Comment:** There are two objects. The Visual Studio Code runtime instantiates an MCP client object to maintain the connection to the Sentry MCP server. On connecting afterward to the local filesystem server, it instantiates an additional client object for that second connection.

**Draft:** "The filesystem integration is not a real MCP server, since it runs on my laptop."
**Comment:** Location does not matter to the definition. An MCP server is a program that provides context to MCP clients, wherever it runs. Both local and remote execution are possible.

**Draft:** "MCP decides how the editor passes the retrieved context to its model."
**Comment:** That is outside the protocol. MCP deals only with context exchange, and it leaves the use of LLMs and the management of received context to the AI application.

**Suggested rewrite:** "Visual Studio Code, the host, creates one client for the Sentry server and another for the filesystem server, then decides for itself how to use the context they return."